**Q: Batch API: what's the catch with half price?**

Time. The Claude Batch API costs 50% less and carries no quality cost, and in exchange your results arrive within 24 hours instead of as an immediate response.

That makes it a fit for any job where nobody is waiting on the answer, such as summarizing a backlog of old support tickets or tagging a product catalog that's due later in the week. It's the wrong tool for a live chat or anything else with a person watching the screen. Sort your Claude API traffic by whether it can wait up to a day, and move the patient share to batch processing.